**Our internal validation needs every summary tied back to raw data. My worry is that an AI would just make up notebook references. How does Claude get them from Benchling?**

With the Benchling connector connected, asking Claude to "link all my notebook entries" makes it query Benchling's database and retrieve the actual entry IDs, which it returns as clickable links. The references come from your workspace, so the summary keeps full traceability back to the raw experimental data. That traceability is essential for regulatory compliance and for internal validation like yours. Include the linking request in your prompt, for example as the last sentence when you ask Claude to compare two studies.